"It asked me to prove it was me again, and then it refused." That is the whole ticket that reaches Kofi on the help desk of an engineering consultancy. He needs to learn what the person tried and why it did not work.

The Claude Compliance API records a `step_up_authentication_failed` activity when an additional identity check fails. Kofi can pull these from the activity feed:

```
GET /v1/compliance/activities?activity_types[]=step_up_authentication_failed
```

Two fields answer his questions. `method` is the verification method the user attempted, and it is `"device_key"`, `"webauthn"` or `"unspecified"`. `reason` says why the attempt failed, and it is `"challenge_rejected"`, `"verification_failed"` or `"unspecified"`. With the activity's `actor` and its optional `created_at`, he can look for the entry that matches the ticket and report both the method and the reason.